**Rows from the per-user token report have null `starting_at` and `ending_at` even though I passed a start date. Bug?**

No. In the legacy Get Per-User Token Usage response (`GET /v1/organizations/analytics/user_usage_report`, Claude Enterprise plan), the row-level `starting_at` and `ending_at` describe the row's UTC time bucket, not your query range. Both are null unless the request sets `bucket_width` to `1d`, `1h` or `1m`.

With a bucket width, they become RFC 3339 timestamps: `starting_at` is inclusive, and `ending_at` is exclusive and one `bucket_width` later. The request must then include the `ending_at` parameter, and `1m` limits the range to 24 hours. Without `bucket_width`, each row aggregates the requested range, with both bounds rounded down to the hour.